**Management Case versus Base Case normalization**

Normalization adjusts reported EBITDA (earnings before interest, taxes, depreciation and amortization) for items such as one-time charges. The datapack-builder skill, found in the investment-banking plugin of Anthropic's financial-services GitHub repository, contrasts an aggressive approach with a conservative one.

| | Management Case | Base Case |
|---|---|---|
| Adjustments included | All that management proposes | Only clearly non-recurring items |
| "Non-recurring" and "one-time" labels | Company's definition of "non-recurring" is accepted | Recurring "one-time" charges get higher scrutiny |
| Character | More aggressive | More conservative; speculative adjustments excluded |
| Purpose | Understanding management's view | Recommended for investment decisions; defensible to an investment committee |

Recurrence is also the test in several of the skill's rules for individual adjustments. A restructuring charge qualifies for an add-back only when it is truly non-recurring, for example a facility closure or one-time severance, and its nature and rationale must be documented. A company that restructures every year does not get the add-back.

Legal settlements face a similar question. The skill permits the add-back only for a truly isolated incident and asks for the settlement's nature to be recorded. It also asks whether this is a single settlement or part of a pattern of litigation, and whether such costs are a normal part of doing business.

Impairment charges are removed only if they are truly non-recurring, whereas gains and losses on asset sales are excluded from operating EBITDA. For both, the skill calls for documenting which assets were sold or impaired and why, and for adjusting revenue if those assets generated operating income.